To keep a tabletop game studio's rules wiki current, an agent edits Notion pages using a key read from `NOTION_API_KEY`. The studio's developer wants the key stored once per user and then wants proof of where it will be inserted.

In Claude Managed Agents (beta, header `managed-agents-2026-04-01`), a vault holds one end user's credentials, and an `environment_variable` credential gives the sandbox a placeholder that becomes the real key only as a request goes out. With the Python SDK:

```python
env_credential = client.beta.vaults.credentials.create(
    vault_id=vault.id,
    display_name="Notion API key for sandbox",
    auth={
        "type": "environment_variable",
        "secret_name": "NOTION_API_KEY",
        "secret_value": "ntn_your-secret-here",
        "networking": {
            "type": "limited",
            "allowed_hosts": ["api.notion.com"],
        },
        "injection_location": {"header": True},
    },
)
if env_credential.auth.type == "environment_variable":
    location = env_credential.auth.injection_location
    print(f"header: {location.header}, body: {location.body}")
```

The output is `header: True, body: False`, read from `env_credential.auth.injection_location`. The `secret_value` is write-only and never comes back. Self-hosted sandboxes don't yet support this credential type.